**Our managed settings name an Amazon Bedrock guardrail in a header. Does that still apply when Claude Code traffic goes through the Claude apps gateway?**

Don't count on that header: the Claude apps gateway doesn't forward an Amazon Bedrock guardrail that managed settings name in a header. On the gateway, check whether a `bedrock` upstream sets a `guardrail`.

Claude Code 2.1.319 (November 6, 2026) added a start-up log warning for this gap. The gateway writes it when both conditions hold: managed settings name a Bedrock guardrail in a header, and no `bedrock` upstream sets a `guardrail`. Read the gateway's log at start-up to see whether your configuration triggers it.